**Q: An older guide tells me to use `wallets-upload-v3` to load wallets into TRES Finance. I assume that's just an old name for `tres-wallets-upload`?**

Correct. `wallets-upload-v3` is a legacy alias that older docs may still use, and the current skill ID in the TRES Finance plugin for Claude Code is `tres-wallets-upload`.

The skill uploads and onboards multiple on-chain wallets or exchange accounts into TRES. You can supply them in a CSV/Excel file or type them manually. It guides you through wallet type selection, input collection, validation, an HTML preview that you can edit, and exchange credential collection. The wallets or accounts are then created in batches via the TRES MCP API.